# Retrieving One RBAC Group in the Claude API

The Claude API has an endpoint named Get RBAC Group, which returns a single RBAC Group when it is given that group's ID. The operation is an HTTP GET request to this path:

```
GET /v1/organizations/rbac_groups/{rbac_group_id}
```

Get RBAC Group belongs to the RBAC Groups API, and that API is open only to Claude Enterprise organizations. An organization that is not a Claude Enterprise organization cannot use it.

The segment in braces is the endpoint's one path parameter. It is called `rbac_group_id`, its type is string, and its value is the ID of the RBAC Group to fetch. Because the ID goes directly in the URL, the caller has to know it before making the request.

The endpoint responds with an `RBACGroup` object. In the reference's example of a 200 response, that object has seven fields: `id`, `created_at`, `name`, `role_ids`, `source_type`, `type` and `updated_at`. Two of them describe what the object is. The `type` field holds the string `"rbac_group"`, and the `id` field begins with the prefix `rbac_group_`; the sample value is `rbac_group_012rppKaSVsmTo6NqRDXQXNF`.

For that sample group, the request URL would read:

```
https://api.anthropic.com/v1/organizations/rbac_groups/rbac_group_012rppKaSVsmTo6NqRDXQXNF
```

The value substituted for `rbac_group_id` in the path is the same kind of identifier that comes back as `id` in the response body.